**Moving around a Claude Code prompt in vim NORMAL mode**

To reach the very beginning of your input in Claude Code's vim NORMAL mode, press `gg`, and to land at the start of the last line, press `G`. Within a line, the start is `0`, the end is `$`, and the first non-blank character is `^`. Word by word, go forward with `w`, back with `b`, or to a word's end with `e`. Left is `h`, down is `j`, up is `k`, and right is `l` or `Space`.